"Set it once at the top and let everything inherit" is how an architecture firm's admin tool handles most of Claude's Slack settings. The Go developer behind it tries the same for when Claude speaks up, and Update Slack Workspace answers `400`.

In the Claude Tag API (beta, Claude Enterprise organizations only), that behavior is `reply_mode` (`ReplyMode` in the Go SDK), and only a channel stores it. A workspace's JSON always shows `null` for it. A non-`null` value is refused with `400` when it goes to a workspace or to a channel that can't store a reply mode.

The tool therefore loops over the channels and calls Update Slack Channel for each one with this `settings` object:

```json
{"settings": {"reply_mode": {"type": "mention_only"}}}
```

It also handles a `400` from any channel that can't store a mode.